The technology director of a district with a dozen schools notices teachers signing up for AI tools one by one. She would prefer to give everyone the same tool under accounts her office runs. Anthropic's Claude for Teachers has a free plan for US K-12 schools and districts that does this. It gives Claude for Teachers to every educator on the school or district domain. The accounts are centrally managed and come with enterprise-level features like role-based access controls and single sign-on (SSO). The plan also includes K-12 terms and a student data privacy agreement, and it states that models are never trained on conversations. A district that signs up by June 30, 2027 gets a full year of free access, with extra usage limits applying.